**Question:** Which settings should I review before I delete the setup-generated CA on a Claude Enterprise MCP tunnel? We run both Helm and Compose.

**Answer:** Compare your configuration with these conditions and correct any value that differs before deleting the certificate authority (CA).

For Helm, look in `values.yaml`, or in the Application on Argo CD:

- `tunnel.domain` is set.
- `certificates` has only `setupTokenSecret`, and it names the `tunnel-setup` Secret.
- `setup.skip` isn't `true`.

For Docker Compose, the `setup` service and `.env` must match the reference deployment. Your own values, any forward proxy lines and any `COMPOSE_PROJECT_NAME` line are the permitted differences. Fix these first, because the deletion is irreversible and setup has to run immediately after it.